**I always assumed that removing someone from our Claude organization kills every API key they touched. True?**

Only for some keys. On Claude Platform, the outcome of removing a user depends on the key type, and there are four cases:

- **Personal keys** stop working when their user is removed from the organization.
- **Service account keys**, which act as a non-human identity, survive the removal of the user who created them. They stop if the service account is archived.
- **Workspace API keys** continue to work.
- **Keys in the Claude Code workspace** are bound to the member who created them and stop when that member is removed.

An offboarding checklist should therefore sort keys by type. Service account keys and workspace API keys need a separate decision, because removing the person leaves both running.